**Q: Security review question: if we let users authenticate through Claude, do their Claude passwords ever touch our servers?**

No. Sign in with Claude, a beta feature of Claude Platform, never gives your application the user's Claude credentials. You receive the name and email address that the user approves. The feature adds Claude as a sign-in option, so someone with a Claude account can use it to sign up for your product or sign in to it. They can start in two places: your connector in Claude, or your own app or website. In both cases the person signs in to Claude itself and approves what gets shared with you. Because it is a Beta Service, endpoints, parameters and behavior can change.